# Worked example: reading "API returned an empty or malformed response"

A developer on guest Wi-Fi sends Claude Code a prompt, and the turn ends with this error:

```text
API returned an empty or malformed response (HTTP 200) — check for a proxy or gateway intercepting the request.
```

**What happened.** A streaming request failed, so Claude Code retried it without streaming. The retry received an HTTP success status, but the body wasn't a Claude API message. Typical bodies are an HTML error or sign-in page, an empty body, or JSON in another format. Claude Code doesn't retry again after this.

**What the rest of the message offers.** A `Response:` clause gives the content type, the kind of body (`body is an HTML page` or `empty body`, for example), the size in bytes, and whether an Anthropic request id was present. It also lists a recognizable server such as `nginx` or `cloudflare` and intermediary headers such as `cf-ray` or `via` when the response carries them. A further sentence names the failed streaming request's id and the failure that triggered the retry. Versions before v2.1.234 printed nothing after `intercepting the request`.

**Diagnosis.** The developer's clause says `body is an HTML page` and reports no Anthropic request id. Either sign, or a named server, means that something between Claude Code and the API answered in the API's place. On guest Wi-Fi, the network's sign-in page is the likely responder.

**Fix.** The developer completes the Wi-Fi sign-in in a browser and retries. Someone routing through an LLM gateway would instead test the route with a direct request and repair the hop that returns the non-API response.